Each `configs` entry in the Claude Managed Agents toolset `agent_toolset_20260401` overrides the defaults for one built-in tool. Its shape is `{ "name": "...", "type": "...", "enabled": bool, "permission_policy": {...} }`. The `name` picks the tool and takes one of eight values: `bash`, `read`, `write`, `edit`, `glob`, `grep`, `web_fetch` or `web_search`. Entries for the last two accept web settings in addition to those fields. This entry switches off the file-writing tool:

```json
{ "name": "write", "enabled": false }
```